# Annotated listing: a streamed reply that can change models

This Python program streams an answer from `claude-opus-5-5` and lets client-side fallback, a beta feature of the Claude SDKs, retry on `claude-opus-4-8` after a refusal.

```python
from anthropic import Anthropic, BetaFallbackState, BetaRefusalFallbackMiddleware

client = Anthropic(
    middleware=[BetaRefusalFallbackMiddleware([{"model": "claude-opus-4-8"}])],  # A
)
state = BetaFallbackState()

with (
    state,  # B
    client.beta.messages.stream(
        model="claude-opus-5-5",  # C
        max_tokens=1024,
        messages=[{"role": "user", "content": "Explain stack canaries in C programs."}],
    ) as stream,
):
    for text in stream.text_stream:  # D
        print(text, end="", flush=True)
    response = stream.get_final_message()  # E
print("\nServed by", response.model)  # F
```

**A.** This line switches the feature on. The `Anthropic` constructor takes a `middleware` list, and `BetaRefusalFallbackMiddleware` takes a list of dicts, each naming a fallback model.

**B.** One `with` statement opens both the conversation's state object and the stream. The state records which model took over.

**C.** The model to try first isn't given to the middleware. It belongs in the call's own `model` argument, here on a beta Messages method.

**D.** The loop is ordinary streaming code. If a retry happens, the middleware adds the fallback model's events to this open stream.

**E.** `get_final_message()` returns the completed message. Production code should look at its stop reason, because some refusals aren't retried during streaming.

**F.** `response.model` names the model that served the answer, which may differ from the one on line C. The response also carries `fallback` blocks marking each handover between models. Server-side fallback, where the API does the retrying, reports in the same two ways, though the two features differ in some details.